# Worked example: preparing a remote-only MCP server from Windows

Dana runs a weather MCP server that is available only at the public endpoint `https://weather.example.com/mcp`. It has no npm package. She wants its metadata in the MCP Registry, which is in preview, and she works on Windows.

She starts with the `mcp-publisher` CLI. Windows archives are named `mcp-publisher_windows_$arch.tar.gz`, where `$arch` is `arm64` or `amd64`. Her machine needs `amd64`, so in PowerShell she runs:

```powershell
Invoke-WebRequest -Uri "https://github.com/modelcontextprotocol/registry/releases/latest/download/mcp-publisher_windows_amd64.tar.gz" -OutFile "mcp-publisher.tar.gz"
tar xf mcp-publisher.tar.gz mcp-publisher.exe
```

After extraction she moves `mcp-publisher.exe` to a directory in her PATH.

Next, in the server's project directory, she runs `mcp-publisher init`. This writes a `server.json` template, partly filled from the project, for her to review and edit. Opening it, she finds a `packages` entry even though she ships no package. That is expected, because `init` generates `packages` for remote-only servers too. She deletes that array and puts a `remotes` array in its place:

```json
"remotes": [
  {
    "type": "streamable-http",
    "url": "https://weather.example.com/mcp"
  }
]
```

The URL has to be publicly accessible, and hers is.

To authenticate through GitHub, Dana runs `mcp-publisher login github`. The terminal shows "Waiting for authorization..." along with a code in the style of `ABCD-1234`. She opens `https://github.com/login/device`, types in the code from her own terminal, and authorizes the application. Back in PowerShell she sees "Successfully authenticated!" followed by "✓ Successfully logged in". GitHub authentication requires her server name to start with `io.github.` plus her username and a slash.